**Decision guide: when to replace each exposed secret in self-hosted Claude Managed Agents**

Upgrading doesn't invalidate a secret that an earlier release exposed. The secret works until you replace it, and the right moment for that depends on how it was exposed.

| Situation | Risk | When | Action |
| --- | --- | --- | --- |
| `cma-server-admin` was given an environment key where an ID belonged | The key might be in the server log | Can be done before the upgrade | Search logs for `sk-ant-oat01-...` and replace every key found |
| Your own worker holds the server API key in an environment variable | Agents can read it | Can be done before the upgrade | Remove it from the worker, then replace it and your environment keys |
| Your own workers use the `srt` sandboxing script | Sandbox code could read the environment key | Can be done before the upgrade | Set up the script and its policy again from the new archive's documentation, then replace the environment key |
| You rotated the encryption key over a possible leak | The earlier key plus an old backup can still sign workers' tokens | During the upgrade, right after the database backup | Stop every server and delete the signing key |
| With the egress gateway, an `environment_variable` credential contains `%25` or ends in `%2` | Sandbox code could read the value | After every egress gateway is upgraded | Replace the credential |

The signing key is deleted with this statement, and the new release generates another at startup:

```sql
DELETE FROM store_config WHERE key = 'worker_token_key';
```

Gateway credentials wait for the last gateway's upgrade so that the replacement values aren't exposed in the same way.